A Claude Managed Agents client in Python that exits the moment it starts may have launched the async reference custom tool loop too early. That loop begins by reading the session's history and quits at once when the most recent turn has finished. Sending the `user.message` first gives it an active turn to serve. Code adapted from the simple synchronous streaming loop has the opposite habit, since that loop opens its stream before the message is sent.